**Q: After updating the `ant` CLI, the beta `set` command for a plugin's installation setting is gone, and I no longer see the plugins beta header being sent. Did something break?**

Both changes were deliberate. Version 2.20.0 of Anthropic's `ant` CLI (2026-12-14) added support for plugins and plugin marketplaces outside beta. The beta plugins methods and commands stopped sending the `ce-plugins-2026-09-01` beta header because the API no longer needs it. In the SDK libraries and the CLI, the beta method and command that write a plugin's installation setting were renamed from `set` to `update`, the name they have outside beta. Change your calls to `update`. Also check your targets: in the SDK libraries, for beta callers, an installation setting's target lost its `organization_member` variant.